**Q: Our app for signing in with Claude shows as under review. If I attach connectors now, does that let me skip the usual prep work?**

No, attaching them late changes just one step. While the OAuth app is in review, **Submit for review** under **Connectors** on its **Settings** tab in the Claude Console might be available. If so, use it from your organization's default workspace, and the connectors join the same review.

That action stands in for selecting connectors at publish time and for nothing else. You still test each connector first, show the Claude sign-in button to everyone as soon as the app is **Active**, and check every connector's status, since the app can be approved without a connector. Signing in with Claude is in beta, so behavior can change.